The one-line status bar of a desktop app for planning data migrations keeps growing into a paragraph. Its developer reads the raw Messages API stream and appends every thinking fragment to the bar, as he does for answer text.

He enabled thinking titles, the beta feature (`"display": "titles"` with the `thinking-display-titles-2026-12-01` beta) that streams short lines about what Claude is working on. Each title arrives as its own `thinking_delta` inside a `content_block_delta` event and ends in a newline:

```sse
event: content_block_delta
data: {"type":"content_block_delta","index":0,"delta":{"type":"thinking_delta","thinking":"Outlining the bulk copy and change capture step.\n"}}

event: content_block_delta
data: {"type":"content_block_delta","index":0,"delta":{"type":"thinking_delta","thinking":""}}
```

The bar should show the latest title, so each new one replaces the previous text. Some events, like the second above, have an empty `thinking` string. The handler should skip them, which leaves the last title on screen.